# Design note: the token request from the Claude apps gateway to the IdP

This note follows one request, the Claude apps gateway's call to the token endpoint of its identity provider (IdP), in a deployment with certificate client authentication and a forward proxy.

**The credential.** Under `oidc.token_endpoint_auth_method: private_key_jwt` (Claude Code v2.1.284 or later on the gateway server), no secret leaves the gateway. It signs a short-lived JWT with the certificate's private key, using RS256, at developer sign-in and at every session refresh. The certificate is identified through the `x5t` and `x5t#S256` thumbprint headers rather than a `kid`, so the design works only with an IdP that can look up a registered certificate by thumbprint.

**The credential's lifecycle.** Key and certificate are read a single time, at boot, and a changed file has no effect before a restart. During a rolling restart, some replicas present the old certificate and others the new one. Rotation covers that overlap: register the new certificate next to the old one, swap the files and restart, and delete the old certificate only after all replicas have restarted.

**The network path.** Who resolves the hostname depends on the mode:

* With `oidc.use_proxy: true` (v2.1.227 or later), the gateway resolves it and asks the proxy for the address. The proxy must permit `CONNECT` to the IP address of the issuer and of each host in the discovery document, and must also permit other outbound traffic such as upstreams, telemetry and Google group lookups.
* Under proxy-only egress (v2.1.277 or later), the gateway hands over the hostname unresolved, and IdP requests use the proxy unless `use_proxy: false` is set. The gateway then doesn't check the resolved address, so the proxy's allowlist must be at least as strict as the gateway's own check.